A work-product header that depends on the user's role sits in the `## Outputs` section of `~/.claude/plugins/config/claude-for-legal/employment-legal/CLAUDE.md`. The same file supplies the jurisdictional footprint, the escalation table and any expansion notes already recorded. Reading those items for context and placing that header at the top of its output are instructions that Claude receives from `international-expansion`, the international hiring skill in the employment-legal plugin of Anthropic's claude-for-legal repository.